**Q: My language isn't covered by the Claude Code Migration Kit's dependency mappers. I gather I should fork it rather than send a pull request?**

That's right. The Claude Code Migration Kit is reference code published as a companion to a blog post, "How Anthropic runs large-scale code migrations with Claude Code," and it is not accepting contributions. The README also says the repo is not actively maintained and that issues and PRs are not monitored. Forking is explicitly welcome: you can fork the kit and adapt the dependency mappers, which ship for Python, JS/TS and C headers, to your own ecosystem. The license is Apache-2.0, and its text is in the repository's LICENSE file.